"Features of Claude" is a module in the Claude Academy course "Claude with Amazon Bedrock". It has six lessons, in this order: extended thinking, image support, PDF support, citations, prompt caching and rules of prompt caching. The module comes directly after the quiz on Retrieval Augmented Generation and closes with its own quiz on features of Claude.